Managed Agents sessions that always run with workspace geo `"us"`, with no option to configure that setting, are a feature of one platform's data residency support. Workspace geo determines where data is stored at rest and where endpoint processing, such as code execution, takes place. The same platform makes data residency available in both the Messages API and Managed Agents, and any model listed for one API is listed for the other. This describes Claude Platform on AWS.